`build-poptin-email-segment` belongs to Email Campaigns - Automations.app, a plugin of Poptin email campaign skills on the Claude marketplace. The skill creates new Poptin segments or updates existing ones, and the segments are reusable. Its description lists four kinds of input that a segment can be built from: verified contact properties, tags, purchase behavior, or campaign engagement.